`/reload-plugins` is the Claude Code command that makes certain changes take effect in a skill folder that is also a plugin. Live change detection, which picks up skill edits during a session, covers only `SKILL.md` text. Changes to `.mcp.json`, `agents/`, and `output-styles/` need the command, and so do changes to `hooks/`. The one exception under `hooks/` is a mod's module file when it reloads on its own.